While maintaining a client for the Model Context Protocol (MCP), Sofia finds a corner of the protocol that she considers dead weight. She would like it gone, and she wonders whether simply striking it from the specification is an option.

Removal from MCP has its own path: when it happens, it follows Feature Lifecycle and Deprecation. This sits under the MCP design principle "stability over velocity," which observes that adding to a protocol as widely adopted as MCP is easy while removing from it is nearly impossible. Every addition is regarded as a permanent commitment and a cost for client implementers to support. Sofia should therefore not count on a quick deletion. If she wants to pursue removal, Feature Lifecycle and Deprecation is the process her effort has to go through.